A Zoom Meeting SDK for Web integration can stop authenticating with a key that used to work if its app has been deactivated in Zoom Marketplace. Recovery happens under Zoom Marketplace > Manage > Your Apps, where the developer re-enables the existing app or creates a new app. The troubleshooting guide bundled with the partner-built Zoom plugin in anthropics/knowledge-work-plugins files this case under Error 3710, whose message is "SDK Key is disabled".